# How to build a matter timeline with `/chronology` (litigation-legal plugin)

These steps follow the instructions in the chronology skill of the litigation-legal plugin, published in Anthropic's anthropics/claude-for-legal repository.

**1. Invoke the command.** The argument pattern is `[slug] [--format=working|sof|witness-[name]]`, where the slug is the matter's short name. Choose `working`, `sof` (statement of facts) or a witness-specific timeline.

**2. Know which files get loaded.** The skill directs Claude to read two files:

```
~/.claude/plugins/config/claude-for-legal/litigation-legal/matters/[slug]/matter.md
~/.claude/plugins/config/claude-for-legal/litigation-legal/CLAUDE.md
```

The first supplies the theory, the pivot fact and the key facts. The second supplies the document storage sources and the default matter folder pattern.

**3. Answer the disclosure question.** Before work on a set of litigation documents begins, the skill has Claude ask whether any came through disclosure or discovery in legal proceedings. If so, confirm that the use falls within those proceedings, that you have permission or consent, or that the documents are now public. Without that confirmation, the skill raises this flag: "⚠️ Disclosed documents may have use restrictions. Confirm this use is permitted before proceeding."

**4. Point to your sources.** Paths you give during the session come first, the default matter folder second, and the sources declared in `CLAUDE.md` third. Readable sources are mined for dated events, and unreachable ones are listed under Gaps. Duplicates are merged, and each event keeps its list of sources.

**5. Review the result.** Output goes to `chronology.md` in the matter's folder, or to a format variant when the flag calls for one. If an earlier chronology exists, the version number goes up and you receive a diff summary. Before finalizing, the skill asks you to check the 🔴 entries, the top significance tag, for anything it miscalled.